Before presenting work to executives, team members at the analytics and AI consultancy Quantium can get consistent feedback from an AI counterpart of the leadership team. The purpose is to spread leadership coaching across the whole organization. Anthropic's case study, which lists this among the results of Quantium's Claude adoption, calls these AI counterparts "digital twins."